Code w/ Claude 2026 San Francisco was an event whose program included three kinds of content: keynotes, demos, and conversations with the teams behind Claude. These were recorded at the event, and the recordings were then made available to replay. The Code w/ Claude pages on claude.com describe the material as "Recorded at Code w/ Claude 2026 San Francisco and ready to replay."